`/law-student:cold-call-prep`, a skill in the Law Student plugin of Anthropic's anthropics/claude-for-legal repository, states its rationale directly: "Cold-calling lives or dies on preparation." In the skill's account, the professor who questions students in class has read the case dozens of times and knows the questions, whereas the student has read it once. The skill also sets a limit on its own role, describing itself as "Not a replacement for reading the case. A test that you actually did."